Under 120 words is the limit for the first email in an outreach sequence written for a small business owner. The cap reflects who is reading: the people these owners sell to read messages on a phone in the gaps between jobs. Anthropic's Small Business plugin sets this rule in its outreach-composer skill, in the step where Claude writes the sequence.